A dental lab wants Claude to look up crown orders on an MCP server inside its own network. Its developer has begun a second Dockerfile for a "toolbox" image that would hold certificate scripts next to the tunnel proxy.

That extra image duplicates something already shipped. For MCP tunnels on Claude Platform, a research-preview feature that requires requesting access, the `mcp-proxy` image contains a binary called `setup`, known as the setup component. It has two documented subcommands. `setup init` provisions the tunnel: it attaches to or creates one, generates a CA and server certificate, registers the CA and retrieves the tunnel token. `setup renew-cert` issues a new server certificate from the stored CA.

With Docker Compose, both take the same form:

```bash
docker compose run --rm setup <subcommand>
```

With Helm, the chart's hooks and CronJobs run the binary.